**Recovering from a refused request in Claude Code on a cloud provider**

Automatic fallback normally re-runs a safety-flagged request on another model, but a flagged request can also finish with a refusal. If that happens in a Claude Code session served through Microsoft Foundry, Amazon Bedrock, or Google Cloud's Agent Platform, change models yourself and send the request again. The in-session command for making that switch is `/model`.